**Cache writes and cache reads**

Prompt caching for Claude on Amazon Bedrock involves two operations. The initial request writes to the cache, storing the preprocessing work that Claude did on the input (tokenizing, creating embeddings and adding context). Follow-up requests that include the same content can read from the cache and reuse that stored work instead of starting from scratch. A read depends on the content matching what an earlier request wrote.